Finding a company's brand materials, turning source materials into brand voice guidelines, and applying those guidelines when content is created are three separate tasks, and each has a skill of its own. The skills are discover-brand, guideline-generation and brand-voice-enforcement, in that order. Together they make up the three skills that come with Brand Voice, a plugin in the Claude marketplace.